OpenTelemetry support on Claude Platform comes in two forms: SDK tracing and API tracing. SDK tracing is set up in the developer's application, using an install command for the chosen language and a tracer provider. API tracing is set up by adding a telemetry destination through the Admin API or the Console. The two forms differ in coverage, so one should not be assumed to record the same things as the other.